Two reasons to use the tool search tool in the Claude API concern change over time rather than a fixed threshold. The first is a tool library that keeps growing. The second is tool selection accuracy that drops as tools are added. Either one is enough to justify the tool, which has Claude search the catalog and load only a focused set of relevant definitions for the request at hand.